Two weeks of change approval before a production patch ships counts as a security risk in itself, in Anthropic's assessment. That concern extends to containment steps taken in an emergency, with blocking a network path, rotating a credential and taking a service offline as examples. The remedy is to settle ahead of time who has the authority and how quickly it can be used. Anthropic's "Preparing your security program for AI-accelerated offense" titles this advice "Establish emergency change procedures in advance."